**My colleague can't open my Claude Design design**

*Made a launch design in Claude, and our brand lead says she can't get into it. We work at the same company, so shouldn't it be visible?*

Not until you share it. Other people can't open a design made with Claude Design before you do that. Click **Share**, add the people you want, such as your brand lead and growth lead, and give them edit access. They can then work on it with you directly in Claude, either by editing the design themselves or by leaving a comment that asks Claude to make the change. That keeps the team's review of the piece in one place.